**Beginner question: every response gives me a different container ID when Claude calls my tools from code. Am I doing something wrong?**

That's the default behavior. Programmatic tool calling on the Claude API (code execution tool `code_execution_20260120` or later) uses the same containers as the code execution tool, and each request creates a new one unless you reuse an existing container. To keep state, take the ID from the response's `container` field and send it on the next request. In the Python SDK it's an argument to `client.messages.create`:

```python
container="container_xyz789",  # Reuse the container
```

There is one case where reuse stops being a choice. While a programmatic tool call is waiting for your result, the request must carry the container ID, and the API rejects it otherwise.